Claude Managed Agents sessions started on Claude Platform on AWS operate with `"us"` as the geography for at-rest storage and endpoint processing, and customers on that platform have no option to change it. The setting involved is called workspace geo. It is independent of inference geo, the control for where the model itself runs, and `"us"` is currently the only workspace geo value available.